Clearer instructions, better scripts or tools, more comprehensive examples that guided edge cases, and better guidance on error handling are four candidate explanations for why one skill beat another in a blind comparison. The findings are meant to be specific, with quotations from the skills and transcripts where these are relevant. This work is step 5, "Identify Winner Strengths", for the Post-hoc Analyzer agent in the skill-creator plugin.